**Value Encoding rules against header injection**

The Value Encoding rules of SEP-2243 govern how a client writes values into HTTP headers on the Model Context Protocol (MCP) Streamable HTTP transport. The proposal, created 2026-02-04 and now Final, says clients MUST follow them. The rules ensure that control characters are never included in header values and that non-ASCII values are safely encoded with Base64. They defend against header injection, an attack in which a malicious value containing control characters, especially `\r\n`, lets the attacker add headers or terminate the header section early.